A coding agent kicks off a long test run, and moments later the user has a quick question. With an ordinary tool call on the Claude Messages API, the user watches a spinner for minutes, because Claude is blocked until the tests complete. The fix is for the application to answer the slow call right away, so that Claude stays free to work, and to send the test outcome later when it exists. This pattern is called async tools, a stable Messages API feature on supported models including Claude Sonnet 5.5.